Jackie Bow is the technical lead of Anthropic's Detection Platform Engineering team. Her team works in defensive cybersecurity, which means it detects threats and responds to potential breaches rather than probing for vulnerabilities. Its work covers three activities: monitoring systems for suspicious activity, triaging security alerts, and investigating anomalies before they turn into incidents.